**A form appears when adding a connector**

Nadia, the IT administrator at a furniture maker, adds a vendor's connector in Claude and is asked for a server address and credentials before any sign-in.

The vendor's listing uses `custom_connection`, the authentication type that asks each customer for the OAuth client Claude should use. Claude shows a form with these fields:

* **Server URL**, shown if the listing uses a URL pattern, a regular expression that every customer's URL must match. Claude accepts Nadia's URL only if it matches.
* **OAuth client ID** and **OAuth client secret**. The connector's developer chooses which of the two to ask for, and whether each is required or optional.

Another vendor's form may therefore look different, with no URL field or with only one of the two credential fields.